**We send the same long system prompt with every request. If we move to the Anthropic-managed Claude offering on Google Cloud, do we have to place cache breakpoints by hand?**

No, automatic caching is available there too. Claude Models on Google Cloud (Anthropic managed), the Claude API operated by Anthropic and reached through your Google Cloud project, supports prompt caching with both automatic caching and explicit cache breakpoints, so you can choose either approach for that system prompt.

Two cache durations are offered: 5 minutes, which is the default, and 1 hour. Cache diagnostics is supported as well. None of these prompt caching features is marked beta on this offering. To confirm that the model you plan to call supports one of them, read **Availability** on the feature's page.